**Q: We build on a game engine with lots of large binary assets. Anthropic's large-codebase advice for Claude Code should apply to us as written, right?**

Not as written. Anthropic's May 14, 2026 article "How Claude Code works in large codebases" states that its guidance assumes a conventional setup, one where engineers are the primary contributors, the repo uses Git, and directories follow standard structures. Game engines with large binary assets are one of its named examples of a non-traditional setup. The other two are environments with unconventional version control and codebases where non-engineers contribute. Anthropic says such setups require additional configuration work for Claude Code.